**I ran the swap for the Claude Desktop SSH settings folder and got no output at all. No error means it worked, right?**

No. A successful swap prints `swapped`. These are the lines, run as root on the host:

```bash
test -d /etc/claude-desktop-ssh.new &&
mv -fT /etc/claude-desktop-ssh /etc/claude-desktop-ssh.old &&
mv -fT /etc/claude-desktop-ssh.new /etc/claude-desktop-ssh && echo swapped
```

When they print neither `swapped` nor an error, the new folder `/etc/claude-desktop-ssh.new` wasn't there. Repeat every step of the repair, starting from creating the new folder.

The fix differs when `mv` says that there is no `/etc/claude-desktop-ssh`. In that case, run only the last line:

```bash
mv -fT /etc/claude-desktop-ssh.new /etc/claude-desktop-ssh && echo swapped
```